Code Review is one of the three agents in Claude Ship, Anthropic's product for automating GitHub pull requests. It uses multiple agents of its own to find bugs that can break production. Each finding that it posts states the problem, the trigger and the fix in a few sentences, and carries one of three ranks: Important, Nit or Pre-existing.